**Q: I grouped our Claude Enterprise costs by Slack channel, and the rows don't add up to the ungrouped total. Is data missing?**

The group cap may explain it. In the legacy `GET /v1/organizations/analytics/cost_report` (Claude Enterprise plan, `read:analytics` scope), each time bucket reports at most its top 100 groups. A group beyond that cap gets no row, and no remainder row collects the rest, so grouped buckets aren't exhaustive when a dimension has more than 100 distinct values.

For the full figure, omit `group_by[]`: the default is no grouping, one total per bucket. The accepted dimensions are `claude_tag_category`, `claude_tag_user_id`, `context_window`, `cost_type`, `inference_geo`, `model`, `product`, `rbac_group_id`, `slack_channel_id`, `speed` and `token_type`.